**Self-hosted Claude Managed Agents: announcement**

Self-hosted Claude Managed Agents is a way of running Anthropic's Managed Agents service inside a company's own environment, either in its own cloud or on-premise. Anthropic announced it on November 12, 2026, as a private beta. With it, developers can build agents that work directly in their company's code and internal systems. To request access, a company contacts its Anthropic account team.